On the ordinary-workload eval, the model × effort walk (an eval-driven search across Claude model tiers and effort levels for the cheapest passing configuration) never needs to raise effort to reach its winner. Its entry cell, the highest cost-plausible new-generation tier at low effort, passes. One tier down, low effort passes too once the prompt is clean, and that cell is the eventual winner of the measured migration. The walk continues with one more probe, the next tier further down, to check whether something cheaper also passes.